MCP servers and package registries are treated differently under `limited` (deny-by-default) networking in Claude Managed Agents. An MCP server can be permitted either by its flag or by listing its domain in `allowed_hosts`. For an environment that uses `packages`, no such alternative exists: naming the registry in `allowed_hosts` is not enough, and the request comes back as a 400. The only setting that satisfies the requirement is `allow_package_managers: true`.

```json
{
  "networking": {
    "type": "limited",
    "allow_package_managers": true,
    "allowed_hosts": ["api.example.com"]
  }
}
```